While mapping out the data types for an internal dashboard, Rafael, a systems integrator for a hotel group, reaches the part of Anthropic's Claude API that deals with inviting people to an organization. He assumed that the acting party would always be described as a human user, and he wants to check that before writing a single class for it.

The organization Invites resource defines `OrganizationInviteActor` as a union type, meaning that a value takes one of several alternative forms:

```
OrganizationInviteActor = OrganizationInviteUserActor or OrganizationInviteServiceAccountActor or OrganizationInviteAdminAPIKeyActor or 2 more
```

Three variants are named in that definition: `OrganizationInviteUserActor`, `OrganizationInviteServiceAccountActor` and `OrganizationInviteAdminAPIKeyActor`. Two further variants bring the total to five. Rafael's single class would cover only one of them, so his dashboard needs a branch for each named variant and handling for the other two.